**Which model IDs can I pick for Claude Managed Agents on self-hosted workers?**

*A teammate says it only works with Opus models. Is that right, and is a beta header still needed?*

Your teammate is mistaken: Opus is only one of the supported families. Claude Managed Agents, including monitoring and stopping self-hosted workers, is in beta under the header `managed-agents-2026-04-01`, and it supports these models:

- Fable: `claude-fable-5-2`, `claude-fable-5-1`, `claude-fable-5`
- Mythos: `claude-mythos-5-2`, `claude-mythos-5-1`, `claude-mythos-5`, `claude-mythos-preview`
- Opus: `claude-opus-5-6`, `claude-opus-5-5`, `claude-opus-5`, `claude-opus-4-8`, `claude-opus-4-7`, `claude-opus-4-6`, `claude-opus-4-5-20251101`
- Sonnet: `claude-sonnet-5-6`, `claude-sonnet-5-5`, `claude-sonnet-5`, `claude-sonnet-4-6`
- Haiku: `claude-haiku-5-5`, `claude-haiku-4-5-20251001`

Two of the IDs, `claude-opus-4-5-20251101` and `claude-haiku-4-5-20251001`, carry a date suffix, so copy those in full.